**Q: I want Claude Code to study my codebase and suggest an approach without touching files. Will it still prompt me for every command it runs while looking around?**

Plan mode fits this. It is the Claude Code permission mode in which Claude researches and proposes changes but edits nothing. Reads never need your approval there.

For the commands Claude runs while exploring, it depends on whether auto mode is available to you. Auto mode comes with a classifier, a separate model that reviews actions before they run. When auto mode is available, that classifier also reviews Plan mode's exploratory commands, and the ones it approves run with no prompt. You stay in Plan mode throughout, so your files remain unedited.